**What the runner scaffold's `latency_s` omits**

The `latency_s` value written by the eval runner scaffold, the starter script that executes eval cases for a Claude-powered app, does not include two things: time spent waiting between retries, and attempts that failed. During a latency hill-climb, record both separately whenever retries may be part of the slow tail, meaning the slowest tasks in the distribution.